**Our Agent Skill overwrites files in batches, which makes me nervous. How do experienced authors structure something like that?**

They have the Skill create verifiable intermediate outputs, using the "plan-validate-execute" pattern. Claude first writes its intended changes as a plan in a structured format. A script then validates that plan file. Only afterward does Claude execute it.

The pattern exists because complex, open-ended tasks leave room for mistakes, and validation finds problems before changes are applied. It's recommended for four situations: batch operations, destructive changes, complex validation rules, and high-stakes operations. Overwriting files in batches matches the first two. In a PDF form Skill, for example, the plan is a `changes.json` file that a script checks before any field is updated.